Elli Rader is Chief Revenue Officer of Blank Metal, an AI-native engineering firm founded in 2025, and for a while she was essentially its one-person business development operation. Asked by Anthropic what was at stake as leads started coming in, she said the firm would not have been able to handle the volume without Claude. Clients, in her view, would have been very frustrated at not getting a fast response and would have gone elsewhere.